World Wide Technology (WWT) took Claude to the rest of the company in April, following its engineers' start in February 2026. Anthropic's case study says that a workforce AI summit gave every employee Claude Cowork, Claude Code and Claude's premium models. Employees also received an environment where they can publish and host the applications they build, so a business team with an idea no longer had to wait in IT's queue to see it working.